One screen of a dog-training app shows only Claude's advice, while a trainer's view shows reasoning and advice together. The C# developer wonders whether both screens must unpack the reply in the same way.

`ContentBlock` in the Anthropic C# SDK is a union wrapper: each block wraps one of several variant types, such as `TextBlock` or `ThinkingBlock`. There are two routes to a specific type. LINQ suits the advice-only screen, where `.Select(b => b.Value)` unwraps each block to its variant object and `.OfType<T>()` filters by type:

```csharp
var advice = response.Content.Select(b => b.Value).OfType<TextBlock>();
var reasoning = response.Content.Select(b => b.Value).OfType<ThinkingBlock>();
```

The `TryPick*` methods narrow the union block by block, which suits a single loop that handles several types:

```csharp
foreach (var block in response.Content)
{
    if (block.TryPickText(out TextBlock? text))
        Console.WriteLine(text.Text);
}
```

`TryPickThinking(out ThinkingBlock? t)` does the same for reasoning. The LINQ form needs `System.Linq` in scope.